While reviewing a teammate's setup, a DevOps engineer notices that the list meant to connect the agent to its Slack and GitHub credentials is empty. He asks whether something was forgotten.

Nothing was. The daily-brief quickstart in the `anthropics/claude-quickstarts` repository ships this line in `agents/daily-brief/deployment.md` on purpose:

```yaml
vault_ids: []
```

A vault is the credential store; here it is defined in `vault.yaml` and holds the Slack and GitHub credentials. The agent, environment and memory stores are referenced by file path in this deployment, but a Claude Managed Agents deployment takes vault IDs in `vault_ids` rather than a file reference.

The quickstart fills the list in during setup. After `ant apply` creates the vault, the script `agents/setup.sh` takes the vault's ID from `claude-lock.json` and writes it into the deployment file.